**Q: OpenTelemetry tracing across MCP calls: where does the trace context go?**

In `_meta`, the metadata field that Model Context Protocol (MCP) messages carry. The 2026-07-28 revision of the MCP specification documented conventions for propagating OpenTelemetry trace context through three `_meta` keys: `traceparent`, `tracestate` and `baggage`. The change came from SEP-414. If you instrument an MCP client or server with OpenTelemetry and target the 2026-07-28 revision, use those three key names in `_meta` so that your trace context follows the documented convention, not a naming scheme of your own.